**Q: Claude Agent SDK, nothing stdio, HTTP, or SSE in `options.mcpServers`. How long does the first turn wait for plugin and `.mcp.json` servers?**

At most 2 seconds, for MCP servers that lack a cached tool list and don't provide your `permissionPromptToolName` tool.

Every such plugin or settings-file server gets up to 2 seconds when you turn tool search off, your model lacks tool search, or `ANTHROPIC_BASE_URL` points to a gateway with `ENABLE_TOOL_SEARCH` unset.

Otherwise, only a named server or one that sets `alwaysLoad: true` gets up to 2 seconds, and other servers get no wait. One way to name a server is to list any of its tools, such as `mcp__github__*`, in `allowedTools`. Before Claude Code v2.1.284, naming a server had no effect on the first-turn wait.